Before a team adds anything new to Claude, its IT administrator keeps an inventory of what each add-on brings along and which outside address it talks to. A colleague has asked for the RelayOrb plugin, and the administrator needs two lines for that inventory.

The Claude marketplace listing for RelayOrb gives them under "What's included". The plugin has two parts. The first is a connector named Relayorb, with a capital R, and it connects to `mcp.relayorb.com`. The second is a component named relayorb, written entirely in lowercase, which covers setup and diagnosis tasks such as model routes, app rates and spending limits. Because the two names differ only in their first letter, the administrator records them exactly as listed and puts the address `mcp.relayorb.com` next to Relayorb, the part that makes that connection.